**Avoiding hand-written tool loops and JSON schemas**

Running Claude's tool calls manually has two costs. The loop that executes requests and returns results is a lot of code for simple lookups, and handwriting JSON schemas for every function feels like writing the code twice. The Claude SDKs offer an alternative in which each tool is defined once and the SDK manages the whole back-and-forth of tool use and tool results. It is called the tool runner, and it ships in beta for seven languages: Go, Java, PHP, C#, Ruby, Python and TypeScript.